**Switching `gh` accounts and the built-in GitHub connector**

A user who signs `gh` in to a different GitHub account must connect the local GitHub connector again in Claude Desktop. The app recorded which account the user agreed to connect, along with that answer, and it fetches the token from the command-line tool at every connector start. This applies to Claude Desktop 20.10192.0 or later on third-party inference when the connector's `managedMcpServers` entry omits `clientId`, the setup known as GitHub CLI sign-in.